`.appAttest`, an authentication mode of the beta Swift package Claude for Foundation Models (OS 27 betas), has three prerequisites. First, the app's team ID and bundle ID are registered in the Anthropic console, which issues a client ID; that ID is public configuration and is safe to include in the app binary. Second, the app has the App Attest entitlement, `com.apple.developer.devicecheck.appattest-environment`, which requires an explicitly registered App ID. Third, the app runs on a physical device. Simulators and hardware without a Secure Enclave throw `ClaudeError.attestationUnsupported`, so keep `.apiKey` for simulator iteration.

```swift
ClaudeLanguageModel(name: .sonnet5, auth: .appAttest(clientID: "clid_..."))
```